**Q: While publishing our Claude sign-in OAuth app, I noticed "Include your connectors." Is there a downside to ticking everything?**

There's a timing commitment. With connectors included, Anthropic can turn on the **Continue with Claude** dialog box for them as soon as it approves the app, so include them only if you can show your Claude sign-in button to everyone as soon as the app's status is **Active**. People who sign up through the dialog box need that button to sign in again. Test each connector first, then select up to 10 whose servers use this app's client ID. The Claude Console submits them right after the app. The option might not appear for every app, and Signing in with Claude is in beta.